The redemption window for a fallback credit token is 5 minutes. Fallback credit is the Claude Messages API beta (`fallback-credit-2026-07-01`) that makes it cheaper to retry a refused request on another model, and its token comes from the refusal's `stop_details`. Within those 5 minutes, the retry must be the same request, repeating the prompt, tools and thinking blocks exactly, and it must go to a permitted fallback model. By default, a token that fails produces a 400 error.